**Which kinds of records appear in the tool names**

An operations analyst named Dele wants a quick sense of which company records a spend integration touches: vendors, departments, cards, purchase orders. He scans the Ramp listing in the Claude marketplace for a pattern.

The pattern is a prefix. Twelve of the listing's 17 tools begin with `load_`:

```
load_spend_export     load_spend_exports
load_purchase_orders  load_cards
load_limits           load_entities
load_departments      load_users
load_memos            load_locations
load_spend_programs   load_vendors
```

Reading past the prefix, Dele finds the items he was looking for in `load_vendors`, `load_departments`, `load_cards` and `load_purchase_orders`. The remaining names mention limits, entities, users, memos, locations, spend programs and spend exports. The `load_` group makes up most of the Ramp tool list, with only five of the 17 tools named in some other way.